**`coordinator` and the list of unavailable features**

`coordinator` is the one multiagent type that Claude Managed Agents supports in its beta on Amazon Bedrock, which rules out `multiagent_20261001` and advisors. Seven other features described for the Claude API are also absent on Amazon Bedrock:

* Credential vaults
* Dreams
* Dynamic workflows
* Fast mode
* GitHub repository resources
* Session outcomes
* Webhook notifications